**Giving a shared MCP server an API key without committing the key**

A team that shares an MCP server in Claude Code may need the server to receive an API key while the repository stays free of that key. The solution is to commit the name of an environment variable and nothing more. Suppose the server reads its key from `ROOMS_API_KEY` and was added at project scope, so its entry lives in `.mcp.json` with an empty `env` field. Edit that file by hand and write a variable reference, the variable's name wrapped in `${...}`, as the value:

```json
"env": { "ROOMS_API_KEY": "${ROOMS_API_KEY}" }
```